A touring musician in Canada with no legal training wants to contest the removal of a live recording. For a non-lawyer like her, counter mode of the takedown skill in Anthropic's claude-for-legal ip-legal plugin adds a step, since a DMCA counter-notice is sworn under penalty of perjury and consents to federal court jurisdiction.

The skill tells Claude to ask whether she has reviewed it with a licensed attorney, solicitor, barrister or other authorised legal professional in her jurisdiction. Claude is to state that this step needs licensed professional judgment rather than Claude's review, and to generate a one-page brief for that conversation. Referral resources include a professional regulator's referral service: the state bar in the US, SRA/Bar Standards Board in England & Wales, or Law Society in Scotland/NI/Ireland/Canada/Australia. Law school IP clinics and the ABA IP section (US) are also listed.